**In which states should my chat UI disable the send box for a Claude Managed Agents session that runs workflows?**

Two idle states reject a `user.message` with 400, and you can tell them apart by the `stop_reason` on `session.status_idle`:

- **`budget_reached`:** messages are refused until you raise or remove the session's budget.
- **`requires_action`:** a tool call is waiting on your client, possibly from a thread of a workflow run (a background execution of an agent-written multi-agent program). Answer the waiting calls first, then send the message.

The second state has an exception. A session with async tools can accept a `user.message` while calls are open, so you may not need to lock the input there. Claude Managed Agents is in beta, under the `managed-agents-2026-04-01` header.